The same computer use request to Claude Opus 5.5 could succeed on Amazon Bedrock and fail with a 400 error on the Claude API. As of the model's launch on September 22, 2026, the cause was the older tool, `computer_20251124`, which Bedrock still accepted but the Claude API and Claude Models on Google Cloud (Google managed) rejected. On those two platforms, Claude Opus 5.5 requires the toolset `computer_toolset_20260801`.